Claude for Teachers, Anthropic's offering for US K-12 teachers, schools and districts, gives a full year of free access to those who sign up by June 30, 2027. Anthropic attaches conditions to the offer: extra usage limits apply, the prices shown do not include applicable tax, and prices and plans are subject to change at Anthropic's discretion.